"Make slides from this" was the whole message that a public health lecturer planned to send along with his study on clinic wait times. A request that short leaves out who will be listening and for how long.

In Claude.ai, turning research into a presentation starts with describing the presentation context: the time limit, the audience and the number of presenters. After that comes the request itself, which asks Claude to extract key findings and create structured presentation materials from the research paper and any supporting data. The lecturer could write: "I have 20 minutes, I'm presenting alone, and the audience is nursing students. Extract the key findings from my paper and data file, then create a slide outline and speaker notes." He uploads the paper and the data with that message.